While wiring Claude to a real-estate listings MCP server, a developer sees that the proxy in her cluster listens on plain WebSocket. She wonders where the server certificate she must generate gets used, and which hostnames it should name.

In MCP tunnels, a research preview on Claude Platform, the proxy's listener is plain WebSocket by design. TLS travels inside that stream. This layer is called inner TLS, and in a manual deployment of the Anthropic Helm chart (`setup.enabled: false`) it uses the server certificate she generates.

The certificate's subject alternative name (SAN) must include the wildcard `*.<tunnel-domain>`. Claude reaches each route at a subdomain: a route named `docs` lives at `docs.<your-tunnel-domain>`. With her domain exported as `TUNNEL_DOMAIN`, this line in the OpenSSL extension file lists both the bare domain and the required wildcard:

```
subjectAltName = DNS:${TUNNEL_DOMAIN},DNS:*.${TUNNEL_DOMAIN}
```